**List organization users: active members only**

List organization users in the Claude Compliance API includes a user only while that user is an active member of the organization. A removed user is dropped from the list immediately. Removal does not hide past activity: it remains queryable through the Activity Feed for the full retention window, indexed by the same `user_...` ID that the person had in the list.